**Q: Am I right that `/claude-api cost-optimize` is meant for after the architecture stops moving, not for the middle of a migration?**

Yes, that matches how the single-agent-loop skill in Anthropic's single-agent-loop-kit repository describes it. The skill says `/claude-api cost-optimize` "profiles spend once the design has settled." The skill itself reshapes a multi-agent system in stages, merging subagents, folding them into the main agent loop or keeping them as tools, one measured change at a time. While those changes are under way, the skill's own `scripts/compare.py` puts two eval runs side by side on measures that include tokens and cost. Profiling spend with `/claude-api cost-optimize` comes once that design is settled.